**Specification: SIEM ingestion of Access Transparency events**

**Purpose.** Load Access Transparency events, which record Anthropic's access to and preservation of covered Claude content, into an existing SIEM.

**R1. Input.** The connector reads the Compliance API Activity Feed. This holds for workloads on Claude Platform on AWS as well, whose events are generated in the Compliance API and do not appear in AWS CloudTrail.

**R2. Event types.** The connector ingests `anthropic_access` (a human view) and `cmek_preserve` (content held beyond the standard retention window). One parser serves both, because the fields match and only `type` changes. A preservation event includes values such as these:

```json
{
  "type": "cmek_preserve",
  "actor": { "type": "anthropic_actor", "email_address": null },
  "resource_details": { "type": "message", "id": "msg_0ExampleExampleExample" },
  "accessor_department": "Safeguards",
  "reason_code": "policy_violation_investigation"
}
```

The full sample also has `id`, `created_at`, `accessed_at`, `organization_id`, `organization_uuid` and `transparency_log_leaf_index`, the position in the transparency log (beta).

**R3. Polling.** Consecutive `created_at` windows overlap by at least 2 business days. The feed's usual 1-minute indexing lag does not govern these two types, which can surface up to 2 business days after `created_at`. A smaller overlap risks dropping a late-indexed event.

**R4. No assumed human trigger.** Rules must accept a `cmek_preserve` event that did not follow a human review. Preservation is rare and ordinarily follows such review, for example when a safety review confirms severely harmful content needed for an ongoing investigation, but an automated safety pipeline can also initiate it, and the event is written either way.

**R5. Display for CMEK organizations.** Where a customer-managed encryption key is attached, the event is shown as a key movement. Anthropic has re-encrypted the preserved item outside the customer's key so the investigation does not depend on that key, while the remaining retained content stays under it.